Server-side `fallbacks` take over the job of refusal fallback middleware for programs that use Anthropic's beta Rust SDK for the Claude API, since the `anthropic` crate contains no such middleware. A fallback here means trying a refused request on another model, the fallback model. Not every platform provides server-side `fallbacks`. Where they are unavailable, the Rust application has to retry the request on the fallback model itself.